Felipe, an operations manager, wants Claude to reorganize two years of shift schedules. On earlier jobs he saw only afterward that he would have chosen a different approach, and he had to redo the work. He would like to see the steps before anything begins.

Plan mode suits this. For third-party (3P) deployments, Claude Desktop v20.24353.0 (2027-01-05) added it to chats and tasks. A user can ask Claude to plan first, and Claude starts once the user approves its plan.

For the schedules, Felipe asks for a plan in his task and reads what Claude proposes. The reorganizing waits for his approval, so he has the chance to notice a wrong approach while it is still on the page. He can work the same way in a chat.